**Someone building a filter form asks:** My UI lets people pick organizations, users and projects, then passes all of it to the Claude Compliance API's remote session list. Some combinations return 400. Which ones should the form block?

**Answer:** Once `project_ids[]` is present on `GET /v1/compliance/apps/sessions/remote` (remote sessions run in the cloud), two combination rules apply. Breaking either returns a 400 `invalid_request_error`:

- Adding a user filter gives `project_ids[] cannot be combined with user_ids[].`
- Sending no organization, or more than one, gives `project_ids[] requires exactly one organization_ids[] value.`

When a project is selected, have the form disable the user picker and require a single organization. A request with the right combination looks like this:

```text
GET /v1/compliance/apps/sessions/remote?organization_ids[]={org_id}&project_ids[]={project_id}
```